Where does the answer sit in the response? For a quiz that expects "B", or a short-answer question whose reply opens with the needed name or date, it sits at the very start. Tasks with that shape are usually the best fit for a hard cutoff on Claude API output, a blunt way of lowering latency that may truncate text mid-sentence and call for post-processing. The parameter that applies the cutoff is `max_tokens`.